Deleting a session in self-hosted Claude Managed Agents doesn't remove the review that risk detection, the feature that checks sessions for risky acts, stored for it. Out of the box, reviews never expire from your database, because no retention period is configured. To have reviews and past checks deleted after some time, give a value to `risk_detection.retention_age` (environment variable `CMA_RISK_DETECTION__RETENTION_AGE`, but file-only on Kubernetes and Docker Compose) and apply the change.